# Decision Guide: Where Content Goes in a Plugin Skill

The skill-development skill in the plugin-dev plugin (anthropics/claude-plugins-official) sets a target of 1,500-2,000 words for the body of SKILL.md, the main file of a Claude Code plugin skill. Staying lean means deciding where each piece of material belongs.

**Is it the skill's purpose?** State it in SKILL.md in a few sentences.

**Does it say when the skill should be used?** Put it in the frontmatter description, with specific triggers.

**Does it explain how Claude should use the skill in practice?** Keep it in SKILL.md. Purpose, timing and practical use are the three questions to answer when completing the file.

**Is it detailed material?** Move it to `references/`:
- Detailed patterns go to `references/patterns.md`.
- Advanced techniques go to `references/advanced.md`.
- Migration guides go to `references/migration.md`.
- API references go to `references/api-reference.md`.

**Is it knowledge that gets rediscovered each time?** Document it as a reference, as the `big-query` example does with table schemas and relationships in `references/schema.md`.

**Is it code that gets rewritten each time?** Store a script, like `scripts/rotate_pdf.py` in the `pdf-editor` example.

**Is it boilerplate needed each time?** Store an asset, like the HTML/React template `assets/hello-world/` in the `frontend-webapp-builder` example.

All reusable contents should then be referenced from SKILL.md so that Claude knows how to use them. The skill-development skill shows this layout:

```markdown
## Additional Resources

### Reference Files

For detailed patterns and techniques, consult:
- **`references/patterns.md`** - Common patterns
- **`references/advanced.md`** - Advanced use cases

### Example Files

Working examples in `examples/`:
- **`example-script.sh`** - Working example
```